**Styling a three-column metrics table for a company profile**

Seven metrics fill the sample rows of one PptxGenJS financial table: Revenue, YoY Growth, EBITDA, EBITDA Margin, EPS, Market Cap and EV/EBITDA. Each header cell is bold white text on a `'003366'` fill, written like this:

```javascript
{ text: 'Metric', options: { bold: true, fill: '003366', color: 'FFFFFF' } }
```

Table-wide options set Arial at 10pt, `border: { pt: 0.5, color: 'CCCCCC' }`, `valign: 'middle'` and `colW: [1.8, 1.25, 1.25]` for the column widths. The table is the `slide.addTable()` example in fsi-strip-profile, a skill that Anthropic publishes in the investment-banking plugin of its anthropics/financial-services repository.